**Claude Code won't start with an API key once the sign-in has ended**

A developer has an API key, yet Claude Code refuses to start because the sign-in to the organization has ended. The key doesn't get around this, and the block lasts until the developer follows one of the steps for an ended sign-in. This is the expected behavior on a computer whose managed settings name the Enterprise Admin Console organization in `allowedAdminConsoleOrgUUIDs`.